Tom manages the staff directory for a retail chain. He has a spreadsheet naming who should get Claude Cowork, Claude's feature for delegated multi-step work, on the company's Claude Enterprise plan. His directory also has a "Merchandising" group made up only of regional subgroups, and he expects everyone in them to carry over.

Neither approach works as it stands. Role-based access controls (RBAC), which determine the Claude product surfaces a user can reach, reference groups, not individual users. The groups come from the identity provider (IdP), the system behind company sign-in, and should be created before RBAC is configured.

Nested IdP groups are not supported, and only direct members sync. People who belong to "Merchandising" only through a subgroup would not sync as its members. Tom should turn his spreadsheet into IdP groups with each person added directly, then configure RBAC against those groups.